**Q: I'd assume the engineering was the slowest part when monday.com rebuilt its platform around agents. Right?**

monday.com's team reports the opposite. In Anthropic's August 20, 2026 article, the team says the mental model was harder to change than the technology during its agent-first rebuild. Its explanation is that people naturally want to protect quality and keep improving what already works. Teams had to move from asking "how do we responsibly improve the current product?" to asking "how do we responsibly rebuild it for a different future?" According to monday.com, that shift in the guiding question took longer than the technical work did.